To bring a drifting participant list or mismatched video tiles back in sync in a Zoom Video SDK iOS app, the interface should be rebuilt from delegate events, and cached arrays should not be its only basis. The app also has to deal with reconnecting and with moving into the background or returning to the foreground. These two remedies are what the Zoom plugin for Claude, under `partner-built/zoom-plugin` in Anthropic's knowledge-work-plugins GitHub repository, gives for desync in its "iOS Common Issues" troubleshooting guide.